**What is the actual sequence of a risk detection check?**

*I maintain our self-hosted Claude Managed Agents server and want to know which component does what during a check.*

Three parties take part in risk detection: your team, your server, and Claude. The flow has four steps:

1. For each session that is new or has changed, your server sends the session and the agent's setup to Claude.
2. Claude returns its findings to your server.
3. If automatic pause is turned on, your server pauses agents that have several high-risk sessions.
4. Your server delivers the results and alerts to your team.

Claude's part is the review itself. Pausing agents and notifying people are both handled by your server.